`web_search_requests` and `web_fetch_requests` are the counters inside `server_tool_use`, the part of a Claude Managed Agents (beta) session's `usage` that counts server-executed tool requests for pricing. Web search requests are priced into the session's list cost per request. Web fetch requests have no per-request charge and aren't metered, which is why their counter reads `0`.

```json
{
  "server_tool_use": {
    "web_search_requests": 3,
    "web_fetch_requests": 0
  }
}
```